A book-club app groups its agent's note history by file location and prints a size beside each row. After the developer scrubbed one old entry that spoiled a novel's ending, that row lost its location and its size as well, and the grouping code no longer knew where to put it.

This is how redaction works in Claude Managed Agents memory stores, a beta feature under the `agent-memory-2026-07-22` header. A memory version is the snapshot recorded for one change to a memory. Redacting it, with a `POST` to `/v1/memory_stores/{memory_store_id}/memory_versions/{version_id}/redact`, clears four fields:

- `content`, the text
- `content_sha256`, the hash
- `content_size_bytes`, the size
- `path`, the location in the store

The actor and timestamps are preserved. For redacted rows, the history screen can show who made the change and when, and it cannot rely on the four cleared fields.